A video-editing assistant exposes a custom render tool to Claude, and renders are slow. The developer's loop sits waiting until the render ends before it can answer Claude's call, and she would like to reply sooner and deliver the output afterward.

Async tool calls on the Claude API cover this case. A `tool_result` block, the structure that answers Claude's `tool_use` request, accepts an optional `status` field. Using it, her code can answer the slow custom tool's call while the tool is still running. When the render completes, the actual output goes out in a later `tool_result` block, in a later message. The first block still has to come immediately after the assistant's tool use message. The `status` field is one part of the setup, since async calls place further requirements on the request and the loop.